**Our Claude Enterprise MCP tunnel dropped a connection overnight and nobody on our side changed anything. The client logged `relay disconnected, reconnecting`. Outage?**

Usually it isn't. `relay` is the tunnel client's name for Anthropic's tunnel endpoints, and Anthropic can close a connection at any time, such as during its own deployments. The client reconnects by itself, and new requests use another open connection.

Investigate only if `attempt` keeps rising, all connections stay down for more than 1 minute, or a pod stops being Ready. Then treat it as a client that never connects: run its `doctor` command and fix the failing check. On Helm, replace `<pod>` with a pod that isn't Ready:

```bash
kubectl -n mcp-tunnel exec <pod> -c tunnel-client -- \
  /tunnel-client doctor --config /etc/tunnel-client/config/tunnel-client-config.yaml
```